**Q: Every so often Claude Code asks me "How is Claude doing this session?" I've avoided answering because I assumed a rating sends my whole conversation along with it. Does it?**

It doesn't. That prompt is Claude Code's session quality survey, and responding to it records only your rating. This holds even when you select "Dismiss". As part of the rating prompt itself, Anthropic does not collect or store conversation transcripts, inputs, outputs, or other session data. Unlike thumbs up/down feedback or `/feedback` reports, the survey is a simple product satisfaction metric.

One thing to watch for: after the rating, a separate, optional follow-up may ask whether Anthropic can look at your session transcript. That is a distinct step, and nothing is uploaded unless you explicitly select Yes.